**Four steps between a quote request and the answer**

Producing a quote in Anthropic's Python insurance chatbot for the Claude API follows a set order once the first response arrives. First, the app executes the tool given in `tool_use.name`, passing `tool_use.input`. Second, it saves Claude's whole content list, not just the text, under the `"assistant"` role. Third, it adds the tool's output to the history. Fourth, it makes another API call to obtain customer-facing wording. One condition on the final content block triggers all four steps:

```python
if response_message.content[-1].type == "tool_use":
    tool_use = response_message.content[-1]
```